**Timeline: INC-2044, a fictional incident in Anthropic's oncall-kit**

Anthropic's oncall-kit repository on GitHub (anthropics/oncall-kit) is a reference implementation for putting Claude in a team's incident channel. It is not maintained and does not accept contributions. Among its test fixtures is `test-fixtures/corpus/threads/INC-2044.md`, an incident thread dated 2026-05-20 and labeled "FICTIONAL — test fixture". The thread follows a code-host webhook problem that is closed too early and then relapses.

- **10:17.** Mel Ortiz reports that code-host webhooks are delayed org-wide. The provider's status page shows an incident on the provider's side, and Mel decides to wait it out.
- **12:05.** Mel calls the incident over: "merges flowing again, channel's been quiet 2h — calling this over."
- **16:20.** The problem returns, this time in webhook delivery. Mel writes that merges were fine the whole time and were never the thing to watch. The provider's delivery pipe had degraded separately.
- **Following the relapse.** Kai Chen observes that "merges flowing" never proved delivery was healthy, because delivery is a different path.
- **90 minutes after the relapse.** The provider has resolved both problems, and Mel records the lesson.

That lesson concerns proxies, meaning signals used to stand in for the thing a responder actually cares about. In Mel's words, "a healthy proxy proves only the path it measures — we cleared this on merge health while the actual symptom was webhook delivery." The 12:05 all-clear rested on merge health, which measured one path, while the relapse at 16:20 occurred on another.